A product counsel at a logistics company has been told that a new dispatch-scheduling AI is "supervised," and she wants to know what that word actually covers. The aia-generation skill, which runs AI impact assessments in the AI Governance plugin of Anthropic's claude-for-legal repository, has Claude raise four oversight questions during intake, before any writing begins. Does the output set off an action automatically, or does a person decide what to do with it? Where a person reviews, how often does that person actually change the output? Can people affected by the outputs appeal or get a correction? Is there a named owner accountable for what the system produces? The intake is meant to be conversational rather than a form, and she can start it like this:

```
/ai-governance-legal:aia-generation "AI dispatch scheduling"
```